Raw audio features of the Zoom Video SDK on Linux depend on a system package plus a small configuration file. The Zoom plugin in anthropics/knowledge-work-plugins has developers create `~/.config/zoomus.conf` with these contents:

```
[General]
system.audio.type=default
```

The package that must be present is PulseAudio, which the plugin's guide installs with the command `sudo apt install -y pulseaudio`.